**Worked example: a Windows developer finds the right credential for Claude**

Priya works on Windows and has joined a project that calls Claude in two ways. She starts from the rule that every Claude API request carries a credential identifying the caller, for example herself or one of her organization's service accounts. For Claude Console (`platform.claude.com`) organizations, the options are CLI sign-in, Workload Identity Federation, App Attest and a Developer API key, and the place where the code runs decides among them.

**Task 1: local experiments.** This code runs on her own computer, so she uses the `ant` CLI. A teammate on macOS installed it with `brew install anthropics/tap/ant`, but that route is for macOS. Priya opens Windows Subsystem for Linux (WSL) and uses the curl command, which covers macOS, Linux and WSL:

```bash
curl -fsSL https://platform.claude.com/install/ant.sh | sh
ant auth login
```

Because she signed in inside WSL, she launches her scripts from WSL as well. That is what lets them find the sign-in.

**Task 2: a service on Amazon Bedrock.** Here Priya uses Bedrock's credentials, since code on a cloud platform authenticates with what that platform provides. The same rule would apply on Claude Platform on AWS, Claude Models on Google Cloud or Claude in Microsoft Foundry.

She still has to identify which Bedrock offering the service uses. It creates an `AnthropicBedrock` SDK client, which points to Claude on Amazon Bedrock (`bedrock-runtime`), the offering that also covers `InvokeModel` and `Converse`. Had it called the Messages API at `/anthropic/v1/messages`, the match would have been Claude in Amazon Bedrock (`bedrock-mantle`).